An IT lead at a mid-sized accounting firm wants staff to use Claude inside Excel and Word, but she wants the requests to go through the cloud account her team already manages. The tool for this is the `claude-for-msft-365-install` plugin, published in Anthropic's GitHub repository anthropics/financial-services. It is admin tooling that configures the Claude Office add-in to call an organization's own cloud (Vertex AI, Bedrock, or an LLM gateway) instead of Anthropic's API.

Installation takes two commands. The first adds the repository as a plugin marketplace, and the second installs the plugin from it:

```bash
claude plugin marketplace add anthropics/financial-services
claude plugin install claude-for-msft-365-install@claude-for-financial-services
```

Inside the session, she then runs `/claude-for-msft-365-install:setup` to begin configuration.